**`inference_data_privacy` marks the workspaces tied to a bucket**

`inference_data_privacy` on a Claude API workspace contains `external_storage_id` fields, and a workspace is affected by a customer-owned storage failure when one of them holds the failed bucket's ID. To read them, list your workspaces with `include_default=true` and send the `anthropic-beta: efs-2026-10-01` header. This lookup is needed because `external_storage.failed`, an event from Claude API organization webhooks (beta), names only the bucket, in `data.id`, and leaves out the workspaces that use it.